**For consistency I'd like to prefix every repo entry in my Claude Tag Bundle with its host, like `github.com/acme/api`. Does that work?**

That form isn't valid, because `host` is never `github.com`. The host-prefixed forms, `host/owner/repo` and `host/owner/*`, exist for repositories on a GitHub Enterprise host. They mean the same as `owner/repo` (one repository) and `owner/*` (every repository that the GitHub App reaches in that organization), applied to that host, and only the write access list accepts them. For github.com, leave the host off and write `acme/api` or `acme/*`. In every form, `owner` is a GitHub organization. These formats belong to the Claude Tag API, a beta for Claude Enterprise organizations.